Adaeze edits a neighborhood newsletter and reads long replies from her Claude Code assistant on her phone. She would like them broken into smaller texts, preferably between paragraphs.

Two keys in `~/.claude/channels/imessage/access.json`, the config file of the iMessage plugin for Claude Code in anthropics/claude-plugins-official, control this. `textChunkLimit` is the threshold at which outgoing text is split, 10000 by default. iMessage has no length cap, so the splitting exists for readability. `chunkMode` picks the method: `length` cuts exactly at the limit, while `newline` prefers paragraph boundaries.

```jsonc
"textChunkLimit": 10000,
"chunkMode": "newline"
```

Adaeze wants `newline` and a lower threshold. Both keys can be changed with `/imessage:access set <key> <value>`, for example:

```
/imessage:access set textChunkLimit 5000
```